`api_key`, `apiKey`, `BearerToken` and `BearerAuthTokenProvider` are four names for the same job: giving an Anthropic SDK client a bearer token for Claude on Amazon Bedrock, used instead of AWS credentials. `api_key` belongs to Python's `AnthropicBedrock`, and `apiKey` to TypeScript's `AnthropicBedrock`. `BearerToken` is a property of C#'s `AnthropicBedrockApiTokenCredentials`, while `BearerAuthTokenProvider` is a field of Go's `aws.Config`. The documented example for each language also sets a region such as `us-west-2` next to the token.